**Q: I'm new to this and want to try the Claude Cookbook walkthrough on memory stores for Managed Agents. I installed the `anthropic` package quite a while ago. What do I need before starting?**

The guide "Build agents that remember your users" (April 24, 2026) has three prerequisites:

- An Anthropic API key with access to the Claude Managed Agents beta, set as the `ANTHROPIC_API_KEY` environment variable.
- Python 3.11 or later.
- A recent release of the Anthropic Python SDK.

Your older install may not be enough, because memory store methods require a recent release. The guide installs `anthropic>=0.91.0` in a notebook cell:

```
%pip install -q "anthropic>=0.91.0"
```

Outside a notebook, either of these commands installs the SDK:

```bash
uv add anthropic
# or: pip install -U anthropic
```